**Q: I have a stack of clinical notes to run through clinical-note-extract. Couldn't I paste them all into one prompt and get the same findings?**

No. The clinical-note-extract skill in Anthropic's anthropics/healthcare repository lists this as failure mode 1 in its `failure-modes.md` catalog, under the name batched-document recall collapse. Recall is the share of findings in a note that actually get extracted. The catalog reports that when several notes are concatenated into one prompt, recall on the later notes drops sharply compared with processing each note alone. The miss is silent: no error appears, and findings are simply absent. The skill prevents it with Rule 1, one note per call, so each extraction worker sees exactly one note in a clean context.